**Q: I'm about to remove a model from `inferenceModels` on our third-party (3P) Claude Desktop deployment. What happens to people's sessions and scheduled tasks that were saved on it?**

They run on the default model. Claude Desktop v5.1231.0 (2026-11-10) changed sessions and scheduled tasks saved on a model that `inferenceModels` doesn't list so that they use the default model, which is the first model in the list. The order of the list therefore matters. Before you remove the model, check which entry comes first in `inferenceModels`, because that is the model those saved sessions and scheduled tasks will run on.